A new research technician wants to extend a senior scientist's shared Claude Science analysis but hesitates. She fears that her experiments will mess up the scientist's work, and she isn't sure she will have the input spreadsheet to work from.

Neither worry applies. When she continues a Claude Science chat shared by someone in her organization, for example by selecting **Continue in your own chat**, she gets her own chat. It keeps a copy of the shared messages and files, including files that the scientist attached, so the spreadsheet comes along. The scientist's original chat doesn't change.

Continuing a shared chat is done on a computer and is available on Team and Enterprise plans without HIPAA compliance enabled.